**What "streaming input" does and doesn't cover**

In the Claude Agent SDK, the term streaming input refers to one direction of traffic: the messages that an application sends to Claude during an open session. The term does not describe how Claude's reply appears to the user. Displaying a response while Claude is still generating it is a separate subject, streaming responses in real time.